# Decision guide: export your Claude data, or move your account?

People who change accounts often reach for Claude's data export first. Whether it helps depends on where you are going.

**You want a copy of your history.** Choose the export. It gives you conversation data, your account's user data, voice recordings you shared with Anthropic, and your saved monthly recaps, with some exceptions for recaps. Expect gaps: the original files you uploaded are not in it, and your saved Personal Finance dashboard is not in it yet.

**You want your chats in a different personal account.** No supported route exists. An export can't be imported into another personal Claude account, and Anthropic does not support migrating data between personal accounts.

**You are joining a Team or Enterprise organization.** You don't need an export for this. Much of your work can be brought directly into the organization's workspace. Two limits apply: not everything moves, and the move is possible only when your personal account and your organization use the same email address.

**You plan to delete or close the old account.** Save the artifacts you want to keep before you do. Exports list artifacts as links, and you can't open those links after the account is deleted or closed. The export that Anthropic emails when a personal account closes doesn't include artifacts, so it can't replace copies you saved yourself.